Ingrid writes onboarding guides for an embedded software group. She heard that some Claude models are restricted at her company and worries that the "which model to pick" chapter will have nothing left to recommend.

The restriction is narrow. Her company uses Claude Code on Claude for Enterprise with Zero Data Retention (ZDR), and four Covered Models are affected. Claude Fable 5.2, Fable 5.1 and Fable 5 require data retention by default, with access governed by the Covered Models policies. Claude Opus 5.6 requires data retention unless Anthropic confirms the organization's eligibility to use it under ZDR for internal use and the organization accepts any required terms. Other models remain available under ZDR. Ingrid's guide can point readers to one of them, Opus 5.5:

```
/model claude-opus-5-5
```